**Why a connected client can't move a Claude Code session to another folder**

Someone connected to a Claude Code session from a client may find that the session won't move to a different folder. That restriction dates from November 9, 2026, when version 2.1.321 tied these sessions to the folder where they began. It applies to Remote Control sessions, so the folder chosen at the start is the one the session keeps.